The data handling status of Claude Managed Agents reads "Not eligible" in both categories: zero data retention (ZDR) and HIPAA. Managed Agents is a beta feature on the Claude API and Claude Platform on AWS, and agents assembled in the Claude Console fall under the same status. The HIPAA entry applies to all Managed Agents sub-features, with none left out. The ZDR entry carries one exception, which is self-hosted Managed Agents under Legacy ZDR.